A bootcamp instructor has two problems after an evening with a sample AI mail client: something in the app itself looks broken, and she has a separate question about the Anthropic API. She also wonders under what terms the code is offered. Her draft message lumps everything together with no clear recipient.

Anthropic's Email Agent Demo, built to demonstrate the Claude Code SDK, is sample code provided as-is under the MIT License for demonstration purposes. Her two problems go to different places:

- Problems with the demo itself are reported through GitHub Issues on `anthropics/sdk-demos`, at github.com/anthropics/sdk-demos/issues.
- API questions go to Anthropic Support at support.anthropic.com.

She should split the draft, filing the app bug as a GitHub issue and sending the API question to Anthropic Support. Issues related to the Claude Code SDK are directed to the SDK documentation.